The Claude Compliance API gives an organization programmatic access to three kinds of data: activity feed events, chat data, and file content. It covers all of the organization's Claude deployments, so the same interface reaches each of them. Enterprise plan organizations and Claude Platform customers in Claude chats can use it. Anthropic's dedicated government deployments, Claude for Government among them, rely on a separate Compliance API.